How does an application know whether to run another round of tools for Claude or to stop? It checks one field after each Claude API response. The first request supplies the user message together with the `tools` array. If the reply then reports `"refusal"`, `"stop_sequence"`, `"max_tokens"`, `"end_turn"` or anything else apart from `"tool_use"`, the rounds are over. Only `"tool_use"` keeps them going. This pattern is the agentic loop for client-executed tools, and its condition reads `stop_reason == "tool_use"`.